Every listing on a real estate agency's site is supposed to open with "Welcome home to". To force that, the developer wrote those words as the start of the model's own reply and let Claude Haiku 4.5 continue the sentence. The same request sent to Claude Haiku 5.5 is rejected.

Supplying the beginning of the model's answer as a final assistant message is called assistant message prefill. Claude Haiku 5.5 returns an error for prefill, a breaking change from Claude Haiku 4.5.

On Claude Haiku 5.5, the `messages` array has to end with a user turn. The developer deletes the trailing assistant message and moves the requirement into the user's message, for example: "Describe this three-bedroom bungalow. Begin with the words 'Welcome home to'." The last entry in `messages` is then the user's, as Claude Haiku 5.5 requires.